Two people at a small fintech company want similar-sounding things from Claude Code. Priya, the engineering manager, wants one automation capability unavailable to the whole group for now. Leo, a contractor on his own subscription, only wants to change whether he gets it himself, because his plan's default doesn't suit him.

The capability is dynamic workflows, and Claude Code has a separate key for each need. `disableWorkflows` turns dynamic workflows off for everyone, which is what Priya wants. `enableWorkflows` is the one to use for yourself: it turns dynamic workflows on or off against your plan's default, so Leo adds it to his `~/.claude/settings.json`. Both keys can go in any settings file: user, project (`.claude/settings.json`), local (`.claude/settings.local.json`), or the managed settings an organization deploys.